**Q: Do I have to set a beta header by hand for the ZDR eligibility list calls? And is it a single call?**

It takes two requests on the Claude API: find the newest version of Anthropic's zero data retention (ZDR) eligibility list, then download that version's file. Both need the `platform-efs-attestation-2026-11-05` beta, but the SDK and the CLI send it for you.

The first request in the Python SDK asks for one version under the `efs_edc_20261119` policy:

```python
client = anthropic.Anthropic()

page = client.beta.user_profiles.eligibility_lists.list(
    policy="efs_edc_20261119",
    limit=1,
)

for version in page.data:
    print(version.id, version.file.size_bytes, version.file.sha256)
```

Each entry in `data` has a `type` of `eligibility_list`, plus `id`, `policy`, `file.size_bytes`, `file.sha256` and `created_at`. The second request takes that `id`.